A solar installer's quoting tool runs a roof shading analysis that takes several minutes. In a handful of conversations the analysis is delivered, yet Claude asks to keep waiting and the salesperson never hears the outcome. Each of those histories contains an assistant entry with nothing in it.

With async tools on the Claude API, where a slow custom tool call gets a running result and later its output, the response that ends Claude's turn can be empty: its `content` has no blocks. The API accepts that response in `messages` with the late result after it, so no error points to the problem. Claude might then call the `wait` tool and not report the result.

A loop that stores every response needs a check for empty `content` and should leave such a response out of `messages`. The ready result then follows the handling for a left-out response.